To learn when a Claude API conversation first lost reasoning to the preserved-thinking prefix check, and how many turns of reasoning it lost, you need a per-conversation view that counts each block once. Those two answers appear as `first_break_turn` and `distinct_dropped_blocks`, alongside the patterns observed. Deduplication works on the thinking block rather than its position in the request, though the path is retained for reference. The tool that reports all of this after replaying captured traffic is `drop_block_probe.py`.